**The Claude Code sign-in credential on an SSH remote machine**

The credential for the Claude Code sign-in in a Claude Desktop SSH session is held on the remote machine where Claude Code runs. This applies when Desktop is used with a Claude account and signs Claude Code in there for the person using Desktop. Two groups can read the credential: whoever administers the remote machine, and anyone who shares the user's login on it. Give each person their own account on the remote machine.